**Trimming history that contains slow tool calls**

An application that shortens conversation history before a Claude API request must leave certain blocks in place. For work still in progress, the `tool_use` block and all of its `tool_result` blocks stay. For finished work, the `tool_use` block and the first result stay whenever a subsequent result for that call remains in `messages`. These limits apply to async tool calls, meaning custom tool calls answered first with a running result and afterward with late results.